Picture a developer building an internal dashboard that charts Claude Code activity for a team on the Claude Platform. The dashboard needs each person's sessions, their code changes in the form of lines of code, commits and pull requests, and their tool acceptance, all broken out by day. One API supplies this data: the Claude Code Analytics API. The dashboard's backend calls it with a Console Admin API key (`sk-ant-admin01-...`).